# Worked example: preparing managed devices for the Microsoft 365 connector

An agency on Claude for Government has a Conditional Access policy that requires a managed device. Its staff use Claude Desktop on Windows laptops and Macs and want Claude to search Outlook mail from Chat. Chat is enough for the Microsoft 365 connector, so Cowork and Advanced file analysis are not part of the rollout.

The policy means that each sign-in must carry a device-identity claim. The administrator plans for brokered sign-in, which goes through the operating system's account picker and provides the claim directly.

**App registration.** In Microsoft Entra, the administrator confirms that the broker redirect URIs are registered and that **Allow public client flows** is set to **Yes**. The URI for macOS brokered sign-in goes under **Mobile and desktop applications**:

```
msauth.com.anthropic.claudefordesktop://auth
```

**Windows laptops.** These are Entra hybrid joined, which qualifies. Entra joined and Entra registered devices qualify too.

**Macs.** They are already enrolled in device management and registered in Entra ID. Two items remain: installing **Intune Company Portal**, and using device management to deploy an **Extensible SSO** configuration profile of type **Redirect** that points at the Microsoft Enterprise SSO plug-in.

**A Mac that misses the profile.** Without an available broker, Claude Desktop switches to browser sign-in by itself. That sign-in has the claim only if the browser is integrated with device identity, for example a macOS browser with the Enterprise SSO integration deployed. A Windows example is Microsoft Edge signed in with the work account on an Entra-joined device.